`build_manifest.py` is an optional script in the knowledge-wiki quickstart (anthropics/claude-quickstarts) that queries SEC EDGAR and refreshes the size-tiered document manifests. It rewrites the quickstart, mini, standard and full manifests but never core. `manifest_core.json`, the default tier, is a fixed list. All five manifests already ship with the folder, so the script isn't required, and anyone who does use it should run it before fetching the filings, not after.